**What a one-click action records about itself**

A one-click action in the Claude Agent SDK email-agent demo records its own identity, the template behind it, what to show the user, which values to run with, how to look, its session, and when it was made. The sample in the demo's Actions Specification (v2) stores these as `instanceId`, `templateId`, `label` and `description`, `params`, `style`, `sessionId`, and `createdAt`. An object with these fields is called an action instance. Two of the sample's values are produced by function calls in TypeScript:

```typescript
instanceId: "act_" + generateId(),
createdAt: new Date().toISOString()
```